Marcus maintains an internal project-tracking integration, and one of its tools has grown to handle several jobs while its description still mentions only the first. The best practices reference in the mcp-builder skill (Anthropic's anthropics/skills repository) addresses both problems for MCP tools. A tool's description must describe its functionality narrowly and unambiguously, and it must precisely match what the tool actually does. Operations should stay focused and atomic, so Marcus splits the tool into smaller ones. The reference also says to provide four annotations: `readOnlyHint` (the tool does not modify its environment), `destructiveHint` (it may perform destructive updates), `idempotentHint` (repeated calls with the same arguments have no additional effect) and `openWorldHint` (it interacts with external entities). These are hints, not security guarantees.